**When Claude pulls a document from Microsoft 365 through a connector, do different privacy rules apply than for text I type?**

On Claude Team and Enterprise plans, the rules are the same. A connector lets Claude read from another system, and Claude retrieves what's relevant at the time of your request. The retrieved material becomes part of that conversation. It is not used for training by default, other staff see it only if the conversation is shared, admins reach it only through routes such as the Primary Owner's organization-wide data export, and it is kept under the same retention as the rest of the conversation. One thing sits outside these rules: the connected service, Microsoft 365 in your case, still handles your data under its own terms.